**Wait it out, or check push access?**

Push access to the repository from your GitHub account, plus an environment that still exists, are what to verify in **Project settings > Environment** when a Claude Code project says "Claude couldn't access your repository or environment"; retry afterward. A different remedy fits "Claude couldn't reach GitHub to fetch your repository": pause briefly and have Claude start a new thread for that work by asking in the project conversation. Each line accompanies the same message, "Unable to connect to repository". The Projects feature is a public beta on Pro, Max, Ultra, Team, and Enterprise plans.